Marisol maintains a small web shop's storefront alone. She wants Claude Code to run the project's build scripts while she works on something else, but some scripts came from a previous contractor, and she doesn't want a stray command overwriting files elsewhere on her laptop or contacting unknown servers.

Bash sandboxing is the Claude Code feature for this. With it, her operating system limits two things about the shell commands Claude runs: where they can write files, and which network hosts they can reach. A host is a website or server named by its domain, such as `example.com`.

By default, sandboxed commands write to her working directories, a temporary folder at `$TMPDIR`, and some other folders, and the allowed list of hosts starts empty. Reading is much less restricted: commands can still read most files that she can read.